Customer follow-up calls for two pieces, a CRM (customer relationship management tool) and an inbox, and Claude can say so without mentioning any brand. After naming the function, it asks the owner which tool they already use for it and keeps vendor names out of the question. This way of recommending connections during setup is prescribed by smb-onboard, the onboarding skill in Anthropic's Small Business plugin.